A recipe app lets its staff choose the Claude model from a settings dropdown, and the developer needs to know which entries work with the pantry lookup that Claude calls. That lookup runs as a Messages API tool loop with thinking, in which Claude's `thinking` and `tool_use` blocks go back together with a `tool_result`. Anthropic lists these supported models:

- Fable: `claude-fable-5-2`, `claude-fable-5-1`, `claude-fable-5`
- Mythos: `claude-mythos-5-2`, `claude-mythos-5-1`, `claude-mythos-5`, `claude-mythos-preview`
- Opus: `claude-opus-5-6`, `claude-opus-5-5`, `claude-opus-5`, `claude-opus-4-8`, `claude-opus-4-7`, `claude-opus-4-6`, `claude-opus-4-5-20251101`
- Sonnet: `claude-sonnet-5-6`, `claude-sonnet-5-5`, `claude-sonnet-5`, `claude-sonnet-4-6`
- Haiku: `claude-haiku-5-5`, `claude-haiku-4-5-20251001`

The developer fills the dropdown from these twenty IDs and sends the selected one in the `model` field of the first request, then repeats it in the second.